A translation bureau's document tool asks the editor on screen before resending anything. When Claude Opus 5.6 returns `stop_reason: "refusal"`, the editor clicks a button and the tool's own code sends the request to an older model. The developer wants to keep that step rather than adopt server-side fallback, the beta feature that retries refused requests for her on the platforms that support it. She asks whether her choice of retry model is narrowed.

The feature for self-written retries is fallback credit, which is in beta. When a developer writes the retry for a refused Claude Opus 5.6 request, fallback credit applies to all three fallback models: Claude Opus 5.5, Claude Opus 5, and Claude Opus 4.8. The button can target any of them, including `claude-opus-5-5`.